**What does the `anthropic_beta_external_storage` resource in the Anthropic Terraform provider actually represent? Is it storage Anthropic hosts for me?**

No, the bucket is yours. In the Anthropic Terraform provider, which is in public beta and installed from the source address `anthropics/anthropic`, the `anthropic_beta_external_storage` resource stands for a storage bucket that lives in your organization's own cloud account. Anthropic writes inference data into that bucket from every workspace the storage is attached to. You tell the resource which bucket to use through its `provider_config` argument, which has an `aws` form and a `gcp` form. Because the provider is beta pre-release software, Anthropic notes that later changes may break your configuration and require updates to it.